**Q: Who gets to share Claude projects? A friend says she does it at work all the time, but I'm not sure I can.**

Project sharing is a feature of Claude's Team and Enterprise plans. If you're on one of those plans, you can share projects with other users in your organization. Your friend is likely on such a plan at her workplace.

There is one exception even on those plans: an admin can turn off project sharing. So two things decide whether you can share. First, your account needs to be on Team or Enterprise. Second, your admin must not have switched project sharing off. When both hold, you use the "Share project" button to the right of the project name.